Devi manages Claude Enterprise at an events company. A new Claude product looks useful, and she can't tell whether enabling it is her call alone or whether someone else needs to weigh in first.

The third of the three questions re-run for each new product settles this: "Does it move risk?" It asks whether the product gives Claude a new kind of reach. There are three kinds to look for: reach into a new class of data, a new degree of autonomy, or a place in front of new people.

If Devi finds any of them, the organization's risk owner should be consulted. Claude Tag, the Slack product in beta on the Team and Enterprise plans, is one case: a Slack channel with a guest would put people outside the organization in front of Claude's channel-scoped access, which is reach that goes to the risk owner.